**New to Claude Managed Agents here. Is deleting a vault a soft delete, where I can still look up the record later?**

It isn't. Deleting a vault (an end user's set of stored third-party credentials) or an individual credential in Claude Managed Agents, which is in beta, is a hard delete. The record is not retained, so nothing remains to look up afterward.

When you want an audit trail, archive instead. `POST /v1/vaults/{id}/archive` purges the secrets of every credential in the vault while retaining the records, and `POST /v1/vaults/{id}/credentials/{cred_id}/archive` archives a single credential. Archived records can still be listed by passing `include_archived=true`. Choose delete only when you have no need for the record to remain.